A tutoring app answers chemistry homework questions with Claude Sonnet 5.6 on its paid tier and Claude Sonnet 5.5 on its free tier. The developer would like declined questions passed to a backup model, and her draft configuration names an Opus model for the job.

That draft won't work in a `fallbacks` list on the Claude API. The list accepts only permitted fallback models, the models allowed to take over a refusal from the requested model, and for these two Sonnet versions they are all Sonnet models. Claude Sonnet 5.6 permits `claude-sonnet-5-5` and `claude-sonnet-5`. Claude Sonnet 5.5 permits only `claude-sonnet-5`.

Her paid tier can list either or both of its two models, and her free tier lists `claude-sonnet-5`. A retry that redeems fallback credit follows the same limits, while a retry with no credit token can go to any model.